**Sending budget requests to the company's own form**

Diego's retail company handles every spending increase through an internal approval page. Employees on its Claude apps gateway reach their cap in Claude Desktop and then hunt through the intranet for that page.

In Claude Desktop 20.24353.0 or later, Diego can set the `usageLimitRequestUrl` key to the page's address. When a user reaches a Claude apps gateway's spend limit or the token limit and can't ask for more in the app, Claude Desktop shows a **Request more** button that opens that page. In-app requests aren't available, for example, when the gateway's configuration sets `blocked_message` or doesn't set `admin_groups`.

Order matters in the rollout. Diego updates the company's devices first, because earlier versions of Claude Desktop don't recognize the key, and only then sets `usageLimitRequestUrl`.